`schedule` takes three keys in the Field monitor deployment for Claude Managed Agents. `type` is `cron`, `expression` is the cron string `"0 9 * * 1"`, and `timezone` is `America/Los_Angeles`. Together they produce one run per week, on Mondays at 9:00 Los Angeles time.

```yaml
schedule:
  type: cron
  expression: "0 9 * * 1"
  timezone: America/Los_Angeles
```